**The two halves of file staging in self-hosted Managed Agents sandboxes**

Claude Managed Agents is in beta on the Claude API and Claude Platform on AWS, under the beta header `managed-agents-2026-04-01`. In the sandbox-per-session pattern of self-hosting, every session gets a fresh sandbox on the developer's own infrastructure. Something has to launch that sandbox. With a spawn script, the `ant` CLI (`ant beta:worker poll --on-work`) claims work from the environment's queue and calls the script. With the SDK poller, the developer's own code claims the work and does the launching. This passage concerns those two setups.

Anthropic mounts neither files nor GitHub repositories into a self-hosted sandbox. *Staging*, which means putting a session's input files where its tools can use them, is therefore the developer's job, and the work is divided between two pieces of code.

The first piece creates the session. It records what the session needs in the session's `metadata` field, spelled `Metadata` in C# and Go. What it records is a reference to the content, for instance an S3 path for a dataset or a commit SHA for a particular revision of a repository.

The second piece is the spawn script or `--on-work` handler. It retrieves the session, reads the references that the first piece wrote, and brings the corresponding files into the sandbox. The `metadata` field is the channel between the two pieces, so both have to agree on the keys they use.

Two requirements govern the last step. The destination is the working directory, and the deadline is the session's first tool run: the files should already be in place before any tool executes.